# Design note: identity-provider tokens with Claude Desktop on 3P and Amazon Bedrock

**Goal.** Users of Claude Desktop on third-party (3P) sign in at the organization's OpenID Connect provider, and their model requests go to Amazon Bedrock. The design uses `inferenceIdpOidc` (since version 2.7032.0) with `inferenceCredentialKind` set to `external-idp`, and registers the redirect URI for the selected `inferenceIdpAuthFlow` at the provider.

**A proxy is required.** The app presents the user's token as a Bearer credential, and Amazon Bedrock itself does not accept it. `inferenceBedrockBaseUrl` therefore points to a proxy that checks the token. The models also have to be listed in `inferenceModels`.

**The proxy checks the audience.** A proxy that skips the `aud` claim accepts any token from the tenant. The expected value depends on `bearerTokenType`:

| Value | Audience |
|---|---|
| `id_token` (default) | The desktop app's `clientId` |
| `access_token` | Must be the proxy |

An access token suits a proxy that validates as an OAuth resource server. With Microsoft Entra ID, the requested scopes determine the audience, so the proxy's API scope, such as `api://<server-app-id>/.default`, goes in `scopes`.

**Delivery affects the rollout.** `inferenceIdpOidc` is a consent-required key. An MDM profile, the local configuration file or the Enterprise Admin Console can set it without user approval. If a bootstrap server delivers it instead, the value applies only after the user approves it, except where machine-scoped device management set that server's address. `trustBootstrapDelivery` overrides that default behavior.